# Troubleshooting: Claude Fable 5.2 returns thinking but no text

**Symptom.** After a switch from `claude-fable-5-1` to `claude-fable-5-2` on the Messages API, some responses hold a `thinking` block and no text, and they end with `stop_reason: "max_tokens"`.

**Cause.** The tokens spent on thinking count toward `max_tokens`. With a small limit, Claude Fable 5.2 can use the whole allowance on reasoning before it writes any of the answer.

Requests that kept thinking down through the prompt are particularly exposed. Claude Fable 5.1 usually obeys a line such as "answer directly without deliberating," so a tight `max_tokens` could be enough for it. In Anthropic's testing, that kind of line didn't stop Claude Fable 5.2 from thinking at `medium` effort and above. Effort is the parameter that controls how deeply the model thinks.

**Fix.**

1. Delete the prompt lines that ask for less thinking.
2. If you want less deliberation, lower the effort level.
3. If you want to keep the effort level, raise `max_tokens` so that thinking and text both fit.

Don't try to switch thinking off. Adaptive thinking is always on for Claude Fable 5.2, and `thinking: {type: "disabled"}` returns a 400 error.

**Related symptom: agent sessions cost more than expected.** Look at the high end of the effort range. In an agentic coding product at higher levels such as `xhigh` and `max`, Anthropic saw Claude Fable 5.2 start subagents to review its own work. On the same tasks, Claude Fable 5.1 didn't. Check whether subagents ran, because they can make up a large part of a session's cost.